An HR software vendor generates employee handbooks from a short company profile. The profile never changes during a job, so the developer is puzzled that each continuation of a paused handbook reports more input than the call before it.

The vendor continues those turns with Resumable Messages, a beta Claude Platform feature, and the growth is expected. On a resuming request, the earlier output that the model sees is billed as input. That includes the incomplete block, meaning the content block that was unfinished at the pause, which counts toward `input_tokens`.

A cost estimate for a handbook should therefore not multiply the profile's size by the number of requests. For each resuming request, add the earlier handbook text that the model sees to the expected input, and check the estimate against `usage`.